**MCP Python SDK**

The MCP Python SDK is the official Python library for building Model Context Protocol (MCP) servers, the programs that offer tools for Claude to use. Developers define each tool as a Python function with a decorator rather than writing its JSON schema by hand. The SDK reads the function signature and generates the JSON schema automatically. It also handles type validation and error handling, and it creates a server with minimal boilerplate code.